**Q: I saw that NavigateAI merged about 223 PRs from Slack using Claude Tag. Is that the right figure?**

Not quite, since 223 is the approximate number opened and 134 is the number merged. As of Anthropic's "The Claude Tag guide for startups," dated November 13, 2026, Claude had opened about 223 pull requests straight from NavigateAI's Slack threads since June. Of those, 134 had merged, with a median of two hours from open to merge. NavigateAI builds AI copilots for construction field teams. It runs Claude Tag in about 90 channels for alert triage, bug bashes, quick feature building and support escalations.